Scenario-based valuation in the initiating-coverage skill's Task 3 workflow (anthropics/financial-services) lays out bear, base and bull cases in a table. Each case has a probability, revenue CAGR (compound annual growth rate), EBITDA margin, DCF (discounted cash flow) value, comps multiple and weighted-average value. Beneath the table the workflow reports a probability-weighted expected value. The template's example assigns 20% to the bear case, 60% to the base case and 20% to the bull case.